# Decision guide: override a session or publish a new agent version?

The road trip planner quickstart in Anthropic's `anthropics/claude-quickstarts` repository shows two ways to change how a Claude Managed Agents agent runs.

**If one session should run on another model, use an override.** The app creates every session with the `agent_with_overrides` selector, in `src/app/api/session/route.ts`. When a user chooses from the model picker, a `model` override is added to that selector. The same stored agent then reruns on the chosen model, and no per-user copy or new version of the agent is made.

**If the agent itself should change, edit its file.** To alter the model, prompt or tools of either agent, edit its definition and run the setup script again:

```bash
./agents/setup.sh
```

The script calls `ant apply`, which publishes a new version that new trips pick up. The definitions are Markdown files whose frontmatter is the configuration and whose prose is the system prompt: `agents/roadtrip-planner.md` for the planner and `agents/plan-reviewer.md` for the reviewer. The same run also applies `environments/roadtrip-planner.yaml` and `vaults/roadtrip-planner.yaml`.

**If the change concerns plan review, know how the agents are linked.** The planner is a `multiagent` coordinator, and its roster has a single entry, a reviewer agent running Opus. After drafting an itinerary, the planner spawns the reviewer as a thread within the same session, sends it the draft and waits for the critique. Because the roster refers to the reviewer's file, `ant apply` creates the reviewer first and pins the planner to that version.

**If you are finished with the app, tear it down.** `./agents/teardown.sh` archives everything and removes `claude-lock.json`, the file where the resource IDs are recorded.